When shared reference material and a single user's notes have different owners or lifecycles, Claude Managed Agents lets them live in separate memory stores, the public beta feature for text that persists between sessions. The same approach allows one agent config to serve many end-users, teams or projects, each with a store of its own. The ceiling is 8 `memory_store` entries per session. These Python `resources` entries combine a shared store and a per-user store:

```python
resources = [
    {"type": "memory_store", "memory_store_id": shared_store.id, "access": "read_only"},
    {"type": "memory_store", "memory_store_id": user_store.id, "access": "read_write"},
]
```